**I assumed the sample Claude insurance chat wraps up the moment the quote appears. Is there more?**

There is. In the ideal car insurance conversation from Anthropic's customer support agent guide, the customer asks follow-up questions after the quote. Claude answers them as needed, guides the customer to the next steps in the insurance process, and closes out the conversation.

The earlier stages run like this. Claude greets the customer warmly, provides information about electric vehicle coverage, and answers questions on unique electric vehicle needs with links to sources. When the customer asks about something unrelated to insurance or cars, Claude clarifies that it doesn't discuss unrelated topics and steers back. Then it gathers details and presents a quote from the quote generation API tool.